**"Using Cloud Providers" in the Claude Code Base Action README**

Under the heading "Using Cloud Providers", the Claude Code Base Action README lists three methods for authenticating with Claude:

1. The direct Anthropic API, which is the default and requires an API key or OAuth token.
2. Amazon Bedrock, which requires OIDC authentication.
3. Google Vertex AI, which also requires OIDC authentication.

A note beneath the list adds that "Bedrock and Vertex use OIDC authentication exclusively". The action itself is referenced in workflows as `anthropics/claude-code-base-action@beta`.